**Q: What does a good versus a bad notebook opening actually look like for the Claude Cookbooks? Examples help me more than rules.**

The cookbook-audit style guide in anthropics/claude-cookbooks shows one of each. Its good example begins with a concrete pain: an engineering team's GitHub Actions workflows fail for reasons such as flaky tests, dependency conflicts, infrastructure issues or real bugs, and triaging them manually wastes senior engineer time. Only then does it present an AI observability agent as the solution.

The bad example opens with "In this notebook we will build a research agent" and then lists SDK mechanics as its goals: using the `query()` function, setting up a `ClaudeSDKClient`, enabling the WebSearch tool and handling multi-turn conversations. That opening leads with the machinery, which the guide rules out.